Hana does data analysis on a Linux machine in Zsh and on a Windows laptop in PowerShell. Claude Code flickers on both while Claude works, and she would like it to open in the steadier display from launch, without typing a command inside the session.

The `CLAUDE_CODE_NO_FLICKER` environment variable, set before Claude Code starts, turns on fullscreen rendering, the mode where you scroll with the mouse or PageUp inside Claude Code instead of using the terminal's scrollback. In Bash or Zsh:

```bash
CLAUDE_CODE_NO_FLICKER=1 claude
```

In PowerShell:

```powershell
$env:CLAUDE_CODE_NO_FLICKER = "1"; claude
```

She can also put it in `~/.claude/settings.json`:

```json
{
  "env": {
    "CLAUDE_CODE_NO_FLICKER": "1"
  }
}
```

This is an alternative to running `/tui fullscreen`. In screen reader mode, Claude Code renders plain scrolling text except in attached background sessions.